The review that a Model Context Protocol (MCP) proposal faces, and the requirements it must meet for acceptance, do not depend on who backs it. Backing can come from the working group that covers the proposal's scope, once that group approves it under its decision-making process, or, as an exception, from the Core Maintainers. These are the two sponsorship paths for a Specification Enhancement Proposal (SEP): working group sponsorship and Core Maintainer sponsorship.